**Writing a metric for "passed on the first try" in Claude Managed Agents outcomes. I'm checking `iteration == 1` and the count never matches what I see by hand.**

Compare against 0. In Managed Agents (beta), an outcome loops through work, grading and revision, and iterations are 0-indexed. The `span.outcome_evaluation_start` event, sent when the grader begins scoring, includes `outcome_id` and `iteration`, and the first pass is iteration 0. An outcome that meets the rubric straight away therefore closes with a `span.outcome_evaluation_end` event showing `"iteration": 0` and `"result": "satisfied"`.

In Python, with the event as a parsed JSON dict:

```python
def passed_first_try(event):
    return (
        event["type"] == "span.outcome_evaluation_end"
        and event["iteration"] == 0
        and event["result"] == "satisfied"
    )
```

Your current check counts outcomes on their second grading pass.